The caller's organization and workspace must own any memory store that a Claude Managed Agents deployment refers to as an attached resource. Such a store is identified by an ID of the form `memstore_...`. When the Anthropic Terraform provider's `anthropic_beta_deployments` data source lists deployments, that ID appears under `items.resources.memory_store` in the read-only string attribute `memory_store_id`.